**Chronograph before and after Claude: a comparison by team**

Chronograph, a portfolio monitoring and analytics platform for institutional private equity investors, had limited engineering capacity and competing product priorities before it adopted Claude Enterprise. Its business data sat in silos across HubSpot, Notion, Linear and internal databases. Anthropic's case study describes how the work changed. MCP below means the Model Context Protocol, which connects Claude to business systems.

| Team | Before Claude | With Claude |
|---|---|---|
| Customer Success | Staff searched multiple systems manually before client calls. | The team manages clients proactively at scale by bringing internal notes, email context, CRM data and product usage metadata into Claude's context windows. |
| Sales | Representatives spent dozens of hours weekly on lead generation. | Custom Claude workflows monitor media sources and industry announcements for leads, saving dozens of hours weekly and replacing expensive vendor tools. |
| Product and engineering | Lengthy specification documents slowed development cycles. | Product creates working Claude Artifact prototypes that convey a new feature's key capabilities to engineering. |
| Non-technical teams | Insights were hard to reach across siloed systems. | They build real-time dashboards through Claude Artifacts and shared prompts, eliminating Analytics team bottlenecks. |

Co-Founder and CTO Michael Bridge described the change for Product as "turning PRDs into prototypes at speed," PRDs being product requirements documents. Michael Santos, Global Head of Sales, credited Claude, and especially its MCP integrations, with saving reps significant time on administrative tasks before and after meetings. HubSpot, Notion, Gmail and Google Calendar, previously siloed, now work together through Claude's MCP integrations.